A video editor asked Claude to tidy his exports folder every night. The cleanup happens when he works late, but not on nights when he shuts the laptop and goes home.

The cause is the folder he chose while manually setting up the scheduled task in Claude Cowork. Picking a folder in the **Create scheduled task** modal turns on **Require this computer**, and the task then runs only while the computer is awake and Claude Desktop is open. Scheduled tasks otherwise run remotely, regardless of whether the computer is asleep.

To get the cleanup reliably, he can leave the laptop awake with Claude Desktop open when the task is due. A colleague at another company might never see this setting, since **Require this computer** is offered only to organizations with Computer access turned on.